**TLS verification behind a MITM proxy in the Claude Code sandbox on macOS**

With `network.httpProxyPort` used alongside a MITM (man-in-the-middle) proxy and a custom certificate authority, Go-based tools like `terraform`, `gcloud`, and `gh` must contact the macOS TLS trust service to check certificates. The Claude Code sandbox keeps that service, `com.apple.trustd.agent`, out of reach by default. Opening it lets the tools verify certificates, but it also creates a possible data exfiltration route and so weakens the sandbox. The Boolean that opens it is `sandbox.enableWeakerNetworkIsolation`, which is `false` until you set it to `true`.